A Claude Platform user profile must not contain protected health information (PHI). User profiles are the records that let Anthropic attribute Claude API traffic to individual end customers, and the user profiles API isn't a HIPAA-eligible service. The rule covers the user profile as a whole, so keep PHI out of `name`, `metadata`, and the fields of `external_user_details`.